**`async_tools` and `requires_action` in Claude Managed Agents (beta)**

`async_tools`, when enabled on a session in the Claude API's Managed Agents beta, changes how the session leaves the `requires_action` idle state, in which the agent waits on blocking user-input events such as tool confirmations. Such a session does not need every blocking event resolved first. It can return to running after only some of them are resolved, after an accepted `user.message`, or with no input from the client at all. The following `session.status_idle` event can then list other ids in `event_ids`.